A developer worries about two things: undoing a bad prompt edit, and paying for a large model on simple jobs. ABC Legal, a legal document delivery company running a fleet of Claude Managed Agents, found capabilities for both especially important at scale, according to Anthropic's August 17, 2026 customer story.

For undoing edits there is versioning. In ABC Legal's setup, every push creates a new agent version with optimistic locking, and rollback is trivial. For cost there is model flexibility. ABC Legal's default is Claude Sonnet for most agents. It uses Claude Haiku for high-volume and fast tasks, and Claude Opus when deeper reasoning justifies the cost. Swapping one model for another is a one-line change. These defaults are ABC Legal's own choices for its agents.